`onSessionNeedPassword` and `onSessionPasswordWrong` are the two password callbacks of the Zoom Video SDK delegate shown in the Zoom plugin's Linux session-join example. Each takes one parameter, a pointer to an `IZoomVideoSDKPasswordHandler`. The header `BotDelegate.h` declares them under "Password events" and lists the same two names a second time among its empty stubs.

```cpp
// Password events
virtual void onSessionNeedPassword(IZoomVideoSDKPasswordHandler* handler) override;
virtual void onSessionPasswordWrong(IZoomVideoSDKPasswordHandler* handler) override;
```